Jaclyn Rice Nelson, CEO of Tribe AI, said in Anthropic's case study that knowledge and judgment in many enterprises are not documented. For that reason, she said, the problem is not one of "Hey Claude, go connect to my Google Drive." She phrased the real task as "Hey Claude, we need to capture what's in people's heads."